**Cold cache means a time-to-first-token spike on the opening request. Claude API. Any fix?**

Use prompt cache pre-warming. Prompt caching lets the Claude API resume from a prompt prefix it has already processed, but some request has to write that prefix first, and by default it is your first user's request that takes the cache miss. Pre-warming moves the write earlier: you load your system prompt or tool definitions into the cache before a user triggers a real request, by sending a Messages API call with `max_tokens: 0`.

This can shrink the cache-miss latency penalty on that opening interaction and bring down time-to-first-token (TTFT), which is why it suits latency-sensitive applications. Send it at application startup or on a schedule. The cache lifetime still applies, 5 minutes by default.